A financial analyst asks Claude about monthly spending by department, using data his company holds in Databricks. He gets a short answer, then realizes he needs every row behind it for a spreadsheet, and he wonders how the exchange works and whether the full table is available.

With the Databricks Genie connector, the work proceeds in steps, each with its own tool. The question goes to Genie through `view_ask` or `genie_ask`. The response is then retrieved with `genie_poll_response`. If the complete data is needed, as it is for the analyst's spreadsheet, `genie_get_query_result` fetches the full query dataset. That last step is optional and is used only when needed.

```
view_ask or genie_ask     ask the question
genie_poll_response       get the response
genie_get_query_result    fetch the full query dataset, if needed
```